Hassan, a technical writer, keeps one Claude Code window for a user manual and another for release notes. The second window reports `Could not refresh your login because another Claude Code process is refreshing it (or exited mid-refresh)`, and he is about to restart his computer.

A restart isn't where to begin. The message means that his saved claude.ai login needed renewing and that another Claude Code process on the machine held the shared refresh lock, or exited and left it behind. Hassan should try again in a minute. If another process completes the refresh first, his session uses the renewed login.

Should the message keep returning, he closes his other Claude Code windows and processes, then retries. If it still returns with no other Claude Code process running, he runs `/login`.